Checking whether a ChatGPT Ads campaign is ready to launch can involve eligibility, setup, billing readiness and launch dependencies. One skill reviews all four and makes no changes to the account while doing so. It ships in the independent Claude plugin OpenAI Ads Optimizer by Automations.app, where its name is ads-readiness-audit.